A Tokyo stationery retailer's shared HTTP wrapper labels every outgoing request with the `Shift_JIS` charset. Listing plugins works, but uploading one returns `400`.

The Plugins API for Claude Enterprise organizations reports this as `unsupported_charset` in `error.details.error_code`. On an upload or a `validate_archive` request, which checks marketplace content, the `Content-Type` header may name only UTF-8, ISO-8859-1 or US-ASCII as its charset. Naming any other charset causes the rejection, which concerns the header of the request.

The developer can fix it in either of two ways: send the request with no charset in `Content-Type`, or name one of the three accepted charsets. Since the wrapper adds the label automatically, the override has to apply to plugin creates, version uploads and `validate_archive` calls alike.